How long should a client keep waiting on a background job whose status never seems to move? Aisha, who builds a research assistant that calls long-running tools on Model Context Protocol (MCP) servers, hard-coded a ten-minute timer and dislikes the guess.

The MCP Tasks Extension (SEP-2663, created 2026-04-27, Final) gives her a value from the server. A task, the handle for an asynchronously processed `tools/call`, carries `createdAt` and a time-to-live, `ttlMs`. If `ttlMs` is non-null, the client MAY treat it as a backstop: when the task's observable status has not reflected the update after `createdAt` plus `ttlMs` has elapsed, the client MAY consider the task no longer usable.

The value of `ttlMs` MAY change over the task's lifetime, so Aisha recomputes the deadline from each `tasks/get` response. SEP-2663 preserves the accepted design, while the current MCP specification holds the authoritative requirements.